Linking @Claude to a service such as Google Workspace means an admin goes through the provider's consent flow, which yields a token. That token ends up as a credential on whichever identity profile the admin picked to carry the integration. The claude-tag-troubleshoot plugin's `config-guide` skill calls this kind of authenticated link to an external service an OAuth-based connection, as distinct from an MCP connection, which attaches an MCP server to sessions.